# Troubleshooting: Claude's Zoom Requests Crop the Wrong Region

**Symptom.** You gave a model such as claude-fable-5 a zoom tool through the Claude API, a tool that crops a requested region of an image and returns it magnified, and the crops miss the area the model was asking about.

**Check 1: the coordinate format.** Anthropic's vision coordinates guide recommends asking Claude explicitly for absolute pixel coordinates, and recommends against normalized coordinates in the 0–1 range. A tool that asks for fractions of width and height should be changed to take pixels.

**Check 2: the origin and axes.** The Claude Cookbook zoom tool takes a region as (x1, y1)–(x2, y2), where (0, 0) is the top-left corner, x grows to the right and y grows downward. Handler code that counts y upward from the bottom crops a different region.

**Check 3: silent downscaling.** Coordinates from claude-fable-5 describe the image as it was seen, after any automatic downscaling of an over-limit upload. Resize the image yourself first, so that your copy and the model's view are identical. The guide's `resized_size()` reference implementation returns the exact size Claude resizes an image to before padding, and leaves images that already fit untouched. In Python with Pillow:

```python
def prepare_image(image: PILImage.Image) -> PILImage.Image:
    target = resized_size(image.width, image.height)
    if (image.width, image.height) == target:
        return image
    return image.resize(target, PILImage.Resampling.LANCZOS)
```

Upload the result of `prepare_image()`, and coordinates map 1:1 onto it. This is the first of two places where the cookbook's tool calls `resized_size()`. The second is at zoom time, when it finds the largest in-budget size for the enlarged crop.